**Q: We've only hooked up a single MCP server to Claude so far. I think we can still write several different skills on top of it, but has anyone really done that?**

Your thinking is right, and Notion has done it. Anthropic's December 19, 2025 article on skills and Model Context Protocol (MCP) servers confirms that you can build multiple skills for one MCP server, and says a skill can enhance the value you get from a single MCP connection. The server gives Claude access to a system, and each skill teaches Claude a different procedure for using that access. Notion demonstrates the pattern with separate skills for meeting prep, research, knowledge capture and spec-to-implementation. Anthropic also says a single MCP server can support dozens of different skills.